A marketplace, in Claude Code, is a catalog that lists plugins and records where to fetch each one. A plugin is a directory of components, such as skills and hooks, that Claude Code installs as one unit, and most plugins come from a marketplace. It is not the only route: you can load a plugin from a folder someone gives you, or you can build your own.